AppFolio's Teddy Ho, a Principal Product Manager, summarized what property managers gained from the time they reclaimed using the company's Claude-powered messaging. "We've seen the full range of benefits. From teams getting more important tasks done to employees having better work-life balance," he said. Anthropic's case study adds that managers were using that time for higher-value activities.